**Q:** Am I right that turning the camera off with `stopVideo()` in the Zoom Video SDK for Web leaves my video tile behind, and that I have to clean it up separately?

**A:** You are right. `await stream.stopVideo()` stops capturing video and turns off the camera, but the attached video element then shows black or a placeholder. The video-rendering guide in the partner-built Zoom plugin for Claude cleans up with a second step. It gets the current user from `client.getCurrentUserInfo()` and passes that user's `userId` to `stream.detachVideo()`:

```javascript
// Stop capturing video (turns off camera)
await stream.stopVideo();

// Detach to clean up
const currentUser = client.getCurrentUserInfo();
await stream.detachVideo(currentUser.userId);
```